`stop_reason` is the field to inspect for safety refusals on Claude Opus 5.6. When a safety classifier declines a request, the API still returns a normal response, and the field holds this value:

```text
stop_reason: "refusal"
```

A refusal category, which labels the kind of refusal, can also be named in that response. It isn't guaranteed to be there, so application code should use the stop reason for detection.